Section 10.13 Additional Considerations, in protocols generated by the clinical-trial-protocol skill from Anthropic's life-sciences repository, holds study-specific operational details not covered elsewhere, such as biospecimen handling or imaging core lab procedures. It also states any special equipment or facility requirements. If applicable, it sets out emergency procedures: 24/7 emergency contact information for the study team, emergency unblinding procedures, and management of medical emergencies related to the intervention.